**Q: I'm new to this and was skimming the CodeWords plugin for Claude. It looks like it has its own set of tools for secrets, including one for deleting them. Did I get that right?**

Yes. The CodeWords listing in the Claude marketplace includes four tools named for user secrets, and one of them is a delete tool:

```
list_user_secrets
get_user_secret
set_user_secret
delete_user_secret
```

The names cover four verbs: list, get, set, and delete. Note the spelling when you refer to them: `list_user_secrets` is plural, while `get_user_secret`, `set_user_secret`, and `delete_user_secret` each use the singular "secret."